Every time a visitor asks the museum's collection assistant a question, Kwame's script splits the whole exhibition catalog into pieces again and converts each piece into numbers again. He wonders whether that work belongs in the request at all.

It does not. His assistant is a retrieval-augmented generation (RAG) pipeline, and Claude Academy's "Building with the Claude API" course divides such a pipeline into two phases. Three steps are preprocessing done ahead of time: chunking the source document, generating an embedding (a list of numbers) for each chunk, and storing those embeddings in a vector database. The system then pauses and waits. Only when a user submits a query do the remaining steps run: embedding the query, finding the most similar stored embeddings, and sending Claude a prompt with the question and the retrieved chunk. Kwame moves the catalog processing into a job that finishes before visitors arrive.